**Side by side: resending history or using message threads (beta)**

The Claude Messages API offers two ways to carry a conversation from one request to the next. The default is stateless. Message threads, a beta feature, let the API keep the conversation.

| | Stateless default | Message threads (beta) |
| --- | --- | --- |
| What a later request sends | The full conversation history | Only the new messages |
| Who keeps the conversation | The application | The API, on a best-effort basis, and the application as well |
| Lifetime to plan for | Set by the application's own copy | 5 minutes after the last response that the API stored |
| Deletion by the API | Not applicable | No more than 1 hour after the thread's last use |

With the stateless default, continuing a conversation means adding two messages to `messages`. The first is an `assistant` message that holds the response's `content` array with no changes, including any `thinking` and `tool_use` blocks from tool use. The second is the next `user` message.

A thread shrinks what each later request has to send, but it isn't durable storage. It is short-lived by design, and the two time limits mean different things. Five minutes is the expiry to plan around. One hour is the latest point after last use at which the API deletes any thread.

For this reason, an application on threads still keeps its own copy of the conversation. The signal that the copy is needed is a 404 error on a later request, with `error.details.error_code` equal to `thread_not_found`. The recovery is to send the full conversation again and start a new thread.